"Where did my Claude sign-in actually go?" asks a developer of a knitting-pattern converter, who expected to find something in her project folder.

After `ant auth login`, the `ant` CLI keeps credentials under `$ANTHROPIC_CONFIG_DIR`. That directory's default location depends on the operating system, so the path on a teammate's machine may differ from hers.

Files are named after the profile, the name under which the CLI stores a sign-in. Two are involved:

- `credentials/<profile>.json` is written when you sign in.
- `configs/<profile>.json` is created the first time you sign in under that profile.

Suppose she signs in under a name that she hasn't used before:

```bash
ant auth login --profile work
```

She ends up with `credentials/work.json` and `configs/work.json`. A later sign-in under `work` writes the credentials file again, while the config file already exists from the first one.